A memory store in Claude Managed Agents is created with `POST /v1/memory_stores`. The body holds a `name` and a `description`, and the description is shown to the agent. Initial content goes in through `POST /v1/memory_stores/$MEMSTORE_ID/memories`. The store is attached in the `resources` array of a session or deployment, and it is mounted under `/mnt/memory/<store-name-slug>/`; the resource's `mount_path` gives the exact path.

```
POST /v1/memory_stores
{"name":"<name>-memory","description":"<what it holds — shown to the agent>"}

POST /v1/memory_stores/$MEMSTORE_ID/memories
{"path":"/context.md","content":"..."}
```